**`ant beta:worker poll`**

`ant beta:worker poll` starts an always-on worker for a Claude Managed Agents self-hosted sandbox (beta), and it polls the environment's queue until you stop it. The `--workdir` flag sets the working directory; if the flag is omitted, the current directory is used. Create the directory before starting. On Linux, use `/workspace`, the location where Anthropic's cloud sandboxes keep skills and repositories:

```bash
sudo mkdir -p /workspace && sudo chown "$USER" /workspace
ant beta:worker poll --workdir /workspace
```